DRACO and HLE responded very differently when a single Claude Opus 5.5 agent at `medium` effort received a time-matters sentence and an elapsed-time clock (a marker like `[elapsed 252s]`). On DRACO, a deep-research benchmark, the typical task ran in 47% less time and cost 60% less; average cost per task went from $1.13 USD to $0.44 USD, and the score dropped 4.1 points (95% interval 2.9 to 5.2 lower). On HLE, Humanity's Last Exam, the typical question saved only 14% of time and 9% of cost.